Work on a Claude skill continues once it has been uploaded. Real conversations are the next test, and the builder watches whether the skill activates less than it should (under-triggering) or more than it should (over-triggering). Feedback is collected from users, the description and instructions are revised, and the version recorded in the skill's metadata is updated. Anthropic's Complete Guide to Building Skills for Claude lists these steps under "After upload" in its quick checklist.